**Q: How much of my Claude Code usage is going to plugins versus MCP servers? I thought only org admins with telemetry could see that.**

You can see it yourself with the `/usage` command, provided you're on a Pro, Max, Ultra, Team, or Enterprise plan. On those plans, the `/usage` breakdown in Claude Code attributes your recent usage to skills, subagents, plugins, and MCP servers, and shows each as a share of the total. Run `/usage` at the prompt of a Claude Code session on your own machine. Comparing the plugin share with the MCP server share answers your question for recent activity.